**Our managers have narrower access in Windmill than HR admins do. Doesn't connecting through Claude bypass that?**

It does not. The Windmill HR listing in the Claude marketplace states: "All access respects your Windmill role and permissions." That covers everything the connector does, from querying feedback and pulling AI recaps to updating employees, sending pulse surveys and inviting workspace members. A person using the Windmill HR connector in Claude works under the same Windmill role they already hold, so the permissions set in Windmill continue to apply.